**I was going to chart `tool_execution_failed` logs as our Claude for M365 tool failure total. Any problem with that?**

Yes, the chart would undercount. The diagnostic log records that the add-in sends to a custom OpenTelemetry collector, for warnings and errors it logs, are not a count of failures. A tool call that fails in a way the add-in expects produces no `tool_execution_failed` record. A user declining a change is one such case, and a policy blocking a tool is another. Some policy refusals do send a record of their own, so they are not all silent. A failed tool call from a PowerPoint slide worker also sends no `tool_execution_failed` record.